Retained prompts and responses can be held in storage that the customer controls, and a company that delivers Claude to other businesses through Amazon Bedrock can extend that arrangement to them. The company does so by becoming a platform for Enterprise Frontier Safeguards (EFS). In this arrangement the company is called the platform, and the customers it serves are its end customers. The offer is limited to the models covered by EFS.